A Claude Platform organization can have the Compliance API newly switched on while none of its workspaces use EFS yet. That is the state right after the organization gets access to Enterprise Frontier Safeguards (EFS), a beta feature, since enabling it for a workspace is a separate, later step. Reversing the access is not self-service, and the request goes to the organization's Anthropic account team.